**Making a prompt's outputs more reliable**

Suppose you have a prompt for Claude whose outputs are not as dependable or as good as you want. The way forward is to measure how the current version performs and then improve it one step at a time, applying engineering techniques in a systematic way. Claude Academy's "Claude with Amazon Bedrock" course calls this process of writing, evaluating and gradually improving a prompt prompt engineering.